# Decision guide: uv or pip for the Python Claude Agent SDK

The Python package of the Claude Agent SDK is named `claude-agent-sdk`. (Its TypeScript counterpart on npm is `@anthropic-ai/claude-agent-sdk`.) Before choosing an installer, confirm that you have Python 3.10+ and an Anthropic account. The TypeScript route asks for Node.js 18.14+ in place of Python.

**Choose uv if you want virtual environments handled for you.** uv is a fast Python package manager that manages virtual environments automatically. Once uv is installed, two commands initialize a project and add the SDK:

```bash
uv init
uv add claude-agent-sdk
```

**Choose pip if you manage the virtual environment yourself.** With pip you create the environment, activate it and then install the package. The commands depend on the operating system.

For macOS or Linux:

```bash
python3 -m venv .venv
source .venv/bin/activate
pip install claude-agent-sdk
```

For Windows, in PowerShell:

```powershell
py -m venv .venv
.venv\Scripts\Activate.ps1
pip install claude-agent-sdk
```

The Windows route has one known obstacle. PowerShell may refuse to run `Activate.ps1` and report an execution policy error. In that case, run `Set-ExecutionPolicy -Scope Process RemoteSigned` first and then activate the environment.

| Situation | Route |
|---|---|
| You want no manual environment step | uv |
| You use pip on macOS or Linux | `python3 -m venv .venv`, `source .venv/bin/activate`, pip |
| You use pip on Windows | `py -m venv .venv`, `Activate.ps1`, pip |